**Q: There's a `claude-lock.json` in the repo I just inherited, and it has a `resources` key. What is it for?**

That file goes with `ant apply`, the `ant` CLI command for keeping agents, environments and other Claude Managed Agents resources as version-controlled files in a repository. After `ant apply` has run, `claude-lock.json` holds the IDs of those resources. Every entry under `resources` is named after the file that defines it, such as `./agents/summarizer.md`, and contains an `id`.

When you want to run one of the agents, look up the entries for the agent and the environment, then hand their `id` values to `ant beta:sessions create` as `--agent` and `--environment-id`.